**Having Claude Code guard the main checkout**

If you want Claude Code to refuse tool calls that edit the main checkout, run commands from it or redirect git into it, the session has to be isolated in a git worktree (a separate checkout on its own branch). Two actions bring that about. One is launching with the `--worktree` flag while leaving out `--tmux`. The other is Claude relocating the session through its `EnterWorktree` tool. From then on, Claude Code enforces its file-edit, command working-directory and git-redirect checks, which together make up worktree isolation.